**Troubleshooting checklist: comparing a RAG pipeline with the Cookbook's Pinecone tutorial**

This checklist uses the Claude Cookbook's Pinecone tutorial (Python, February 18, 2024, written for claude-2.1) as a reference for retrieval-augmented generation (RAG), in which Claude answers from text fetched out of a vector index. In the code, `vo` is the Voyage AI client and `index` is the Pinecone index.

**Are you searching only on the user's raw question?** The tutorial tries that first with `top_k=5`, calls the results good, and then improves on them. Claude generates search keywords from the question, each keyword is embedded and queried on its own, and the matches are merged. The wider and more diverse search surfaces more relevant product descriptions.

**Do queries use the embedding model the index was built for?** The tutorial's index has dimension 1024, the size of voyage-2 embeddings, and keywords are embedded with that model and flagged as queries:

```python
query_embed = vo.embed([keyword], model="voyage-2", input_type="query")
```

**Does each query return the stored text?** Product descriptions live in each record's metadata. The per-keyword query asks for that metadata and limits itself to the three best matches:

```python
search_results = index.query(vector=query_embed.embeddings, top_k=3, include_metadata=True)
```

**Does the answer prompt separate evidence from question?** In the tutorial, the formatted results come at the start of the prompt. The instruction follows them and reads "Using the search results provided within the <search_results></search_results> tags, please answer the following question", with the user's original question placed between `<question>` and `</question>`.